**The Data retention page and EFS storage on Google Cloud**

The Data retention page in the Claude Console (platform.claude.com/data-controls/retention) is where you connect a Google Cloud Storage bucket for Enterprise Frontier Safeguards (EFS, beta). Open it in the Anthropic organization whose workspaces will use the bucket, select **Organization** at the top, and click **Connect storage**. On Claude Platform, then select **Google Cloud Storage**. Contact your Anthropic account team if **Connect storage** is missing or unavailable, or if **Google Cloud Storage** is marked **Not available yet**.